A corporate trainer wishes that Claude could quiz new hires or show a small graph in the conversation. For now she copies its text answers into slides by hand.

The feature to ask her administrator for is Interactive content, controlled by `mcpAppWidgetsEnabled`. Claude Desktop v20.10192.0 (2026-12-29) added it for third-party (3P) deployments, off by default. With it on, Claude could answer with a chart, a quiz, or another card. Claude could also answer with pictures if web search used Brave, and for that the administrator had to allow `imgs.search.brave.com`. Two details matter to the administrator. OpenTelemetry left the cards out, so they did not appear in that data. Widgets from connectors showed either way, whether the setting was on or off.